**Moving Claude API usage into a CSV file**

Usage data can be flattened into a CSV for analysis in other tools. Query Anthropic's Admin API at `usage_report/messages` with `bucket_width: "1d"`, grouped by model, service tier and workspace, follow the pages, and turn each result into a row like the one below. The Claude Cookbook packages this in Python as `export_usage_to_csv`, which covers 30 days unless told otherwise and stops after 20 pages.

```python
rows = []
for bucket in response.get("data", []):
    for result in bucket["results"]:
        cc = result.get("cache_creation", {})
        rows.append({
            "date": bucket["starting_at"][:10],
            "model": result.get("model", ""),
            "service_tier": result.get("service_tier", ""),
            "workspace_id": result.get("workspace_id", ""),
            "uncached_input_tokens": result.get("uncached_input_tokens", 0),
            "output_tokens": result.get("output_tokens", 0),
            "cache_creation_tokens": cc.get("ephemeral_1h_input_tokens", 0)
            + cc.get("ephemeral_5m_input_tokens", 0),
            "cache_read_tokens": result.get("cache_read_input_tokens", 0),
            "web_search_requests": result.get("server_tool_use", {}).get(
                "web_search_requests", 0
            ),
        })
```